# Questions from a Claude Tag admin connecting Stripe and Vercel

**Our product team uses Stripe, Vercel, Amplitude and GitLab. Does Claude Tag have setup instructions for them?**
All four have a connection guide. Stripe is listed under billing, Vercel under deployments, Amplitude under product analytics and GitLab under code.

**What will I get from one of those guides?**
A guide gives step-by-step setup for one service. The Stripe guide, like the others, walks through creating the credential as a dedicated identity, tells you what goes into the connect form, and states the URL to enter as the **Allowed websites** value.

**I connected Vercel, yet Claude says it can't reach it. What should I do first?**
Go through the checks at the top of the Troubleshoot Claude Tag setup page. Next, verify that the connector is listed for the channel you tested in: open the **Channels** tab under **Claude's access**, select the channel, and look for the Vercel connector in the **Claude's access** table on its page. Afterward, repeat the test in a new thread.

**Claude posted "I hit an authentication error and couldn't finish this turn." Is my Stripe credential bad?**
That message reports something else. Claude posts it when its own request fails an authentication check. The troubleshooting page has an entry titled with that same sentence.

**Then how would a bad Stripe credential look?**
A failing credential for a connected service, whether Stripe, Amplitude or another one, appears as a tool error within Claude's reply.